**Q: 3D Print Designer plugin for Claude: what's in it, and does it connect to anything?**

The Claude marketplace listing for 3D Print Designer shows two included components. One is Pagespool for OpenSCAD, which connects to `api.pagespool.com`. OpenSCAD is the code format in which Claude writes the part's design when using this plugin. The other component is `3d-print-designer`, which is meant for cases where someone describes a functional part for a 3D printer in words or asks for an STL or 3MF file of one. So yes, there is a connection, and the listing names it under Pagespool for OpenSCAD.